**Which file answers an ARR, accounts, adoption or email question?**

An ARR question leads Claude to `reference/finance.md`, which also covers revenue and billing. Accounts belong with opportunities and pipeline in `reference/sales.md`. Adoption sits beside API usage and features in `reference/product.md`, and email joins campaigns and attribution in `reference/marketing.md`. For a single metric, supplied search commands narrow things further:

```bash
grep -i "revenue" reference/finance.md
grep -i "pipeline" reference/sales.md
grep -i "api usage" reference/product.md
```

Both the topic list and the commands appear in `SKILL.md`, the main file of Anthropic's BigQuery Data Analysis example Agent Skill.